Back from two weeks of leave, an engineering director named Adaeze suspects that several finance requests are waiting for sign-off. She also has a new hire whose record she wants to locate.

Her company manages spend, bills, cards and accounting in Light, a finance platform with a connector in the Claude marketplace. Once that connector is connected, she can ask Claude to find team members and see pending approvals. She might type, "Show me the pending approvals," and then, "Find the new member of my team." Among the connector's listed tools are `get_user_details` and `approve_task`. What Claude can reach depends on Adaeze herself, because the Light connector works on the user's behalf and is scoped to that user's account and permissions.